**Q: Go developer here. Can I `go install` the Anthropic CLI, and does my toolchain version matter?**

Yes to both. The `ant` CLI, Anthropic's command-line tool for the Claude API, can be built from source, and doing so requires Go 1.26.11 or newer. With a recent enough toolchain, run:

```sh
go install github.com/anthropics/anthropic-cli/v2/cmd/ant@latest
```

Copy the path exactly, including the `/v2/` segment and the `cmd/ant` suffix. If your Go is older than 1.26.11, upgrade it before building, or skip compilation and use the install script for Linux, WSL and macOS:

```sh
curl -fsSL https://platform.claude.com/install/ant.sh | sh
```